**Q: Newbie question: are there rules about which role goes first or last in the Claude API `messages` array? I'm using Claude Haiku 5.5 with some code we wrote for Haiku 4.5.**

Yes, at both ends. The first message must have the `user` role; an array that opens with `assistant` gets a 400.

The last message matters on Claude Haiku 5.5. Ending with a partly written `assistant` message for the model to continue, known as prefill, also returns a 400 on that model. Look for it in your Haiku 4.5 code, finish with a user turn, and use structured outputs where you relied on prefill:

```json
{"messages": [{"role": "user", "content": "List the invoice totals."}]}
```